The Zoom plugin's virtual microphone example for the Windows Meeting SDK sends audio at a sample rate of 48000 Hz in chunks of 640 bytes. Between chunks it sleeps for 6667 microseconds. The delay is derived from the chunk size: 640 bytes divided by 2 bytes per 16-bit sample, divided by 48000 Hz, is about 6.67 ms.

```cpp
const int sampleRate = 48000;  // 48kHz
const size_t chunkSize = 640;  // Send in 640-byte chunks
std::this_thread::sleep_for(std::chrono::microseconds(6667));
```